"Model IDs and versioning" covers three concepts on Claude Platform: model IDs, aliases and pinned snapshots. The page, at https://platform.claude.com/docs/en/about-claude/models/model-ids-and-versions, explains how each one works. A model ID is the string that identifies a model on a given platform, and it can differ between platforms. Claude Sonnet 5.6, for instance, is `claude-sonnet-5-6` on the Claude API and `global.anthropic.claude-sonnet-5-6` on Amazon Bedrock (bedrock-runtime). Questions about aliases and pinned snapshots are answered on the same page.